An engineer building a Java booking system for a dog-grooming chain plans to send Claude API traffic through a different HTTP library someday. She worries that the Anthropic Java SDK will keep dragging OkHttp into the build even after nothing uses it.

The SDK is packaged to avoid that. It consists of three artifacts:

- `anthropic-java-core` holds the core SDK logic and does not depend on OkHttp.
- `anthropic-java-client-okhttp` is the artifact that depends on OkHttp.
- `anthropic-java` has no logic of its own. It depends on the other two and exposes the APIs of both.

The standard install, `com.anthropic:anthropic-java:3.27.0`, therefore brings in the core and the OkHttp piece together. When she replaces the default HTTP client, she changes the dependency from `anthropic-java` to `anthropic-java-core`, and the unneeded dependencies stay out of her build.